**Can our servers on several hosts just keep files in a local directory?**

*We run self-hosted Claude Managed Agents across multiple machines and hoped to skip cloud storage.*

No. The directory option, `backend: directory`, is only for servers on one host. A deployment that spans hosts uses a bucket, and three kinds are available:

- Amazon S3, with `backend` set to `s3`
- Google Cloud Storage, with `backend` set to `gcs`
- Azure Blob Storage, with `backend` set to `azure`

You can't skip the choice if you want files. On a self-hosted server the Files API is in preview and starts out off. Supplying a file store, the place that holds each file's contents, is what turns it on.